**Q: For a coverage report I need "channels with Claude Tag" divided by "all channels in the workspace". Can both numbers come from Anthropic's API?**

Only the first one can. The Claude Tag API (beta, Claude Enterprise organizations only) lists a channel once it's set up, meaning that Claude Tag holds a settings record for it. List Slack Channels never includes channels without such a record.

Your denominator has to come from Slack, which holds the full list of a workspace's channels.

Label the numerator carefully too. It counts channels that are set up, which happens when a person sets one up in claude.ai, when Claude is first used in it, or when you call Set Up Slack Channel.